**Which signal answers which question about a scheduled run**

Monitoring a Claude Managed Agents scheduled deployment (beta, `managed-agents-2026-04-01`) means choosing among several signals. Match the signal to the question.

**"Did the trigger create a session?"** Read the deployment run, the record of that trigger attempt. A `session_id` value means it succeeded. A `null` `session_id` means creation was rejected, and `error.type` explains why. One run is available at `GET /v1/deployment_runs/{deployment_run_id}`.

**"Which triggers have failed so far?"** List the runs with the error filter:

```bash
curl -fsSL "https://api.anthropic.com/v1/deployment_runs?deployment_id=depl_01xyz&has_error=true" \
  -H "x-api-key: $ANTHROPIC_API_KEY" \
  -H "anthropic-version: 2026-10-21" \
  -H "anthropic-beta: managed-agents-2026-04-01"
```

**"What is the agent doing now?"** Take the `session_id` from the successful run and follow that session in the usual way, by event stream or by webhooks.

**"Is the session stuck waiting for approval?"** A run record with a `session_id` shows that a session was created, so this question needs session signals. Two kinds of tool call pause for approval: those under `always_ask`, which is the default for MCP tools, and those under `auto` that reach no determination. No client is attached when a schedule fires, so a paused call waits indefinitely until something answers it. Choose as follows:

- *Session without async tools:* answer the call from a `session.status_idled` webhook handler.
- *Session with async tools* (deployment field `async_tools: {"type": "enabled"}`): keep that handler, and also list the events of `running` sessions, since the webhook might not fire for such a call.